An alert keeps firing in Aisha's support-desk agent: "lifetime mismatch". Her code asks for a day, receives an hour, treats the difference as a failure and retries the registration in a loop.

Nothing has failed. Under the MCP Events Extension (SEP-3415, 2026-10-05), a webhook subscription made with `events/subscribe` carries the client's suggested lifetime in `ttlMs`, and the server returns its grant in `refreshBefore`. TTL (time to live) values have no rejection path. A server that wants a different lifetime clamps the value, downward or up to its minimum, and the response itself announces the result. A clamped grant is not an error.

Aisha should delete the mismatch check and the retry loop. Her client reads the granted `refreshBefore` and schedules its next `events/subscribe` call, with the same subscription key, before that timestamp.